**The Claude GitHub App and GitHub Actions permissions**

The Claude GitHub App is the GitHub identity that Claude Tag gives Claude. In a channel, Claude acts on GitHub as this app, and the identity carries a fixed set of GitHub Actions permissions. Those permissions can't be altered by supplying other credentials: adding `api.github.com` as a custom connector with your own token leaves them unchanged, since Claude's GitHub requests always act as the Claude GitHub App.